**Q: I assumed that to share MCP servers with my teammates in Claude Code, I should put them in `~/.claude.json`. Is that right?**

No. The MCP reference in the claude-automation-recommender skill, part of the Claude Code Setup plugin, lists `~/.claude.json` as the global config, which makes servers available across all projects. Team sharing is a separate method. The reference gives three ways to connect MCP (Model Context Protocol) servers:

1. Project config (`.mcp.json`), available only in that directory.
2. Global config (`~/.claude.json`), available across all projects.
3. Checked-in `.mcp.json`, available to the entire team.

The third is the one it marks as recommended. Check `.mcp.json` into git, and your whole team gets the same MCP servers.